**Q: I'm new to managing Claude spend through the organization API. My understanding is that a spend limit isn't a lifetime total but resets on a schedule. Have I got that right?**

Yes. Every `SpendLimit` object has a `period` field, of type `SpendLimitPeriod`, that gives the length of the window over which the limit resets. It takes one of three values: `"daily"`, `"weekly"` or `"monthly"`. The limit's `amount` caps spend within each period.

This fragment describes a cap of $500.00 per week, since `amount` is in cents for USD:

```json
{
  "amount": "50000",
  "currency": "USD",
  "period": "weekly"
}
```

With `"period": "monthly"` instead, the same `amount` would cap spend within each month.